**Baseline timed on a laptop, candidate timed on a server**

A developer measures a Claude API app's baseline from one machine, later measures a candidate from another with concurrency maxed out, and sees a gap. That gap cannot be trusted. The same client and path should measure both, the runs should alternate between configurations, and concurrency should be held at a set value. If the difference still sits inside the noise, the report says "can't tell". These requirements come from the latency optimization's measuring and noise rules, which a hill-climb's latency deltas must clear.